A `write:members` Admin API key is bound to the Claude Enterprise organization in which it was created, so linked organizations cannot share one. Each organization's primary owner creates its own. For the beta sign-out endpoint, `POST /v1/organizations/users/{user_id}/sign_out`, create the key ahead of time rather than when a device goes missing. Select `read:members` on the same key if it will also look members up by email address.